Between a vulnerability's disclosure and a verified production fix, some time goes to work and some to waiting on an owner, an approval, a test environment or a maintenance window. Telling the working hours apart from the waiting days, across a team's 20 most recent critical vulnerabilities, shows where the time went. Anthropic Cybersecurity Lead Michael Moore recommends this exercise as the starting move for the project he names "Shorten vulnerability and patch timelines."